"What are my actual options for getting several AI agents to cooperate?" asks a consultant preparing a workshop for a manufacturing client. Anthropic's article "Multi-agent coordination patterns: Five approaches and when to use them" (April 10, 2026) lists five patterns and pairs each with the kind of work it suits:

- Generator-verifier is for quality-critical output with explicit evaluation criteria.
- Orchestrator-subagent is for clear task decomposition with bounded subtasks.
- Agent teams are for parallel, independent, long-running subtasks.
- Message bus is for event-driven pipelines with a growing agent ecosystem.
- Shared-state is for collaborative work where agents build on each other's findings.

The consultant can match each client workflow against these descriptions. Anthropic recommends starting with the simplest pattern that could work and evolving after seeing where it struggles.